A solo developer, Jonas, has drafted instructions that tell an agent how to write release notes for his mobile app. He has one free evening and doubts that a single trial run is worth the trouble, since he can't commit to weeks of tuning.

The run is worth it. His draft is an Agent Skill, instructions in a `SKILL.md` file that an agent loads on activation, and even one pass of execute-then-revise noticeably improves a skill's quality. Execute-then-revise means running the skill against real tasks, feeding all of the results back into the creation process, and rewriting accordingly. Jonas can point the skill at his last release, review what came out, and revise that same evening. Skills for complex domains often benefit from several such passes, so a harder subject than release notes may call for repeating the cycle.